**Q: After feeding tool output back to Claude Fable 5.2, I appended an effort-only system message, and nothing seems to have changed yet. Did I put it somewhere illegal?**

The position is legal. On its own, a Claude API system message with `content: []` and `output_config: {effort: ...}` (beta `mid-conversation-output-config-2026-07-01`, on supported models and platforms) is accepted anywhere in `messages`. What you are seeing is its timing. The message sets effort for later turns, and when it follows a turn made up only of `tool_result` blocks, the change waits for the next user turn that brings new input.

Two habits apply even though any position is accepted: add the message after everything you have already sent, and keep it at that spot in all subsequent requests.